**Q: First time reporting on how often our app invalidates Claude's thinking. What goes at the top of the report?**

The report is called a break profile, and it opens with assumptions and a baseline. It applies to Claude API models with preserved thinking, such as Claude Fable 5.1, where a break is a conversation losing thinking blocks after sent history was edited.

State five assumptions: scope, traffic classes, platform and model, enforcement status, and the quality bar.

Then give three baseline measures:
- the share of conversations with a break
- the distribution of the turn where the first break occurs (median and range)
- how much of the tested slice of conversations actually replayed thinking

The causes you found follow, ranked by reasoning lost.